An older adapter for a piano-lesson planner wrote one label per test case, such as "beginner". Its author now wants cases grouped by skill level and also wants to narrow the view to jazz or classical. Claude Platform's hillclimb eval report handles both through `tags` on each `Example`, the v2 state schema's name for a row of the eval set.

Position matters in this array. `tags[0]` is the primary grouping key that the report UI clusters rows by, and it replaces the singular `category` field of v1. Entries after it act as secondary filters.

```json
{ "id": "c9", "prompt": "Plan a first lesson on swing rhythm.",
  "tags": ["beginner", "jazz"], "results": { "baseline": [] } }
```

With this order the row clusters under "beginner" and can be filtered by "jazz". Writing `["jazz", "beginner"]` would cluster it by genre.